An engineering manager keeps a spreadsheet of the outside projects that her team's development setup draws on, with one column for the terms under which each is released. A developer has just added this entry to the team's `devcontainer.json` file to get the Claude Code CLI installed:

```json
"features": {
    "ghcr.io/anthropics/devcontainer-features/claude-code:1.0": {}
}
```

She needs to fill in the row for it. The entry refers to a Dev Container Feature from Anthropic's GitHub repository anthropics/devcontainer-features, and that project is licensed under the MIT License. She writes "MIT License" in the column. For the details of the license, the repository's README directs readers to the LICENSE file.